The morning after a restore, a developer at a real estate listings site wants to tidy up. She had set the workspace retention to zero to protect idle sessions' files, and would like the normal number back right away.

On self-hosted Claude Managed Agents, she waits. `CMA_SANDBOX_WORKSPACE_KEEP` (in `.env`) or `dispatcher.retentionDays` (in each sandbox values file) goes back only after her usual limit has passed since the restore. On some older releases, she also waits until she upgrades again. Sessions that have been idle for longer then lose `/workspace`, so she first resets the idle time of those she unpaused.

She sets each noted value in the files of the release running at that time. Where she noted none, she removes the setting from `.env` so that the default applies. On Kubernetes, `0` is the default, so she leaves it.